A laundromat chain's maintenance backend is registering an address where Claude Platform will deliver organization-wide event notifications. The developer has a note about which site the receiver serves and can put it either in the URL path or in the description. She'd like it to sit under the company's own encryption key.

The description is the place for it. For organization webhooks (beta), customer-managed encryption keys (CMEK) can protect exactly three endpoint fields: the name, the description, and the signing secret. The endpoint URL, the event types, and every other field are encrypted with Anthropic's key.

One condition applies even to those three fields: the organization's Default Workspace must use a key. If the chain attached its key only to some other workspace, the description isn't covered either.